Spinning off its trivia game into a separate business unit, a mobile studio creates a second organization on Claude Platform on AWS under the same account. The launch checklist says "data terms: inherited from the first org," and the developer is asked to tick the box.

The box should stay open. The first organization has zero data retention (ZDR), the arrangement under which Anthropic doesn't store prompts or responses at rest after the API response is returned, except to comply with law or combat misuse. ZDR is enabled for each organization and does not automatically extend to other organizations under the same account.

This holds on the Claude API, Claude Platform on AWS, and Claude Models on Google Cloud (Anthropic managed). The Anthropic account team must enable ZDR for every new organization, so the developer contacts the studio's Anthropic account representative and asks for it on the trivia organization.